Sofia builds internal tools for a game studio that reaches Claude through Google Cloud (Anthropic managed). She wants a dashboard tile showing what Anthropic has recently sent the organization, and she is stuck on the address: she can't tell where the project name goes or which location to write.

The tile's data comes from List Review Notices, the beta GET endpoint that lists Anthropic's compliance review notices. On Google Cloud (Anthropic managed), its URL is:

```text
https://claude.googleapis.com/v1/projects/$ANTHROPIC_GOOGLE_CLOUD_PROJECT/locations/global/claudeOrganization/invoke/v1/compliance/review/notices
```

The host is `claude.googleapis.com`. Her Google Cloud project goes into the path right after `projects/`, and the location segment reads `global`. After `claudeOrganization/invoke` comes the ordinary endpoint path, `/v1/compliance/review/notices`, so `v1` appears twice in the URL. Sofia sets `ANTHROPIC_GOOGLE_CLOUD_PROJECT` and leaves the rest untouched.